**The Claude API's tunnel list has a `page` parameter, so I just send `page=2` for the second batch, right?**

No, `page` isn't a page number. On List Tunnels (`GET /v1/tunnels`) it is an optional string that takes an opaque pagination cursor, meaning a token you pass back unchanged and don't build yourself. The cursor comes from the `next_page` field of the previous list response.

Make the first call without `page`, copy its `next_page` value, and send it on the next call (here stored in `$NEXT_PAGE`):

```bash
curl -G https://api.anthropic.com/v1/tunnels \
    --data-urlencode "page=$NEXT_PAGE" \
    -H 'anthropic-version: 2026-10-21' \
    -H 'anthropic-beta: mcp-tunnels-2026-06-22' \
    -H "Authorization: Bearer $ANTHROPIC_API_KEY"
```

Stop when `next_page` is null. The Tunnels API is in research preview, needs that beta header, and may change without a deprecation period.